A school librarian, Adaeze, wants an inventory of several hundred scanned worksheets in Google Drive. She asks for 500 results at once and gets far fewer back.

Listing and searching in the Google Drive API v3 is done with `GET /files`. According to the reference in the google-drive-api skill (google-drive plugin, anthropics/claude-tag-plugins), `pageSize` is at most 100 and larger values are clamped, which explains her short result. The call also takes `pageToken`, the parameter for paging.

```
GET /files?pageSize=100&corpora=user&spaces=drive
```

The other parameters shape what comes back. `q` holds the search query, `fields` selects response fields and `orderBy` sorts. `corpora` accepts `user`, `drive`, `allDrives` or `domain`, and `spaces` accepts `drive` or `appDataFolder`. The list is completed by `driveId`, `includeItemsFromAllDrives` and `supportsAllDrives`.